A small accounting-software shop runs self-hosted Claude Managed Agents on Docker Compose. The mail administrator hands over an SMTP password containing an apostrophe, and the developer is unsure how to write it down so that the server reads it correctly.

On Docker Compose, the password goes in `.env` as `CMA_MAIL__PASSWORD`, in single quotes:

```text
CMA_MAIL__PASSWORD='your-password'
```

A single quote inside the password is written as `\'`. The password `owl's-nest` becomes:

```text
CMA_MAIL__PASSWORD='owl\'s-nest'
```

Two patterns aren't allowed. The password can't have a backslash at the end, and it can't have a backslash right before a single quote. If the password has either pattern, the developer asks the administrator for a different one. After editing `.env`, he restarts the server so that it picks up the value.